**Could a Claude agent on a schedule fire every 20 seconds? I'm polling a queue.**

Not at that rate. Scheduled deployments in Claude Managed Agents (beta) support timing down to the minute level, and nothing finer.

The timing lives in the deployment's `schedule`, which defines a cron `expression` and a `timezone`. In C# and Go, those fields are named `Expression` and `Timezone`. This Python value fires at 8:00 PM every Friday, New York time:

```python
schedule={
    "type": "cron",
    "expression": "0 20 * * 5",
    "timezone": "America/New_York",
},
```

The expression is standard POSIX cron with five fields, the first of which is the minute.